**Our tutoring app should let students open a "how did you work that out?" panel. Do I need a second API call asking Claude to explain itself?**

One call can supply it. In the Messages API request, add `"display": "summarized"` to the `thinking` object:

```python
response = client.messages.create(
    model="claude-opus-5-6",
    max_tokens=16000,
    thinking={"type": "adaptive", "display": "summarized"},
    messages=[{"role": "user", "content": prompt}],
)
```

This Python SDK request returns thinking blocks, the parts of the response ahead of the answer, with a readable summary in each block's `thinking` field. Fill your panel from that field. Without the setting, the text is hidden by default. Students get a summary, never the raw thinking. The same summary is useful to you when debugging a prompt, and the cost is identical either way.